Telling a real scaffold from something that only looks like one comes down to who does the thinking. If the intellectual work stays with the student, the support passes; if the support carries out that work on the student's behalf, it does not count as a scaffold at all. Claude is given this check in the English language arts reference of `k12-lesson-differentiation`, Anthropic's skill for adapting lessons into below, at and above proficiency-level versions.